**Read-only access to Claude apps gateway spend limits**

*Hi! I'm building a little reporting dashboard on top of our Claude apps gateway, and I'm nervous about handing it a key that could delete someone's spend cap. Is there a look-but-don't-touch option?*

Yes: `read_keys`, an optional array of `{id, key}` entries in the `admin` block of `gateway.yaml`.

```yaml
admin:
  read_keys:
    - { id: reporting, key: "${GATEWAY_ADMIN_READ_KEY}" }
```

Your dashboard sends the key as `x-api-key`. A read key opens every `GET` admin endpoint, so the dashboard can list caps, fetch a single cap by its ID, and read `/effective` and `/audit`. The access is read-only. Setting and deleting limits with an API key takes an entry in `write_keys` instead. Choose an `id` that no write key already uses.